# Decision Guide: Naming, Describing and Annotating an MCP Tool

The mcp-builder skill's Node/TypeScript guide for v2 of the MCP TypeScript SDK gives conventions for each choice made when defining a tool.

**What should the tool be called?** Choose a snake_case name that states an action and begins with the service. The guide's examples are `slack_send_message`, `github_create_issue` and `asana_list_tasks`.

**Which fields does it need?** Every tool gets a `title`, which is its display name, plus a `description` and `annotations`. An `inputSchema` is added if the tool takes arguments.

**What belongs in the description?** According to the guide, the model reads the `description` to decide when and how to call the tool. Cover four things: what the tool does, what it returns, when a sibling tool is the better choice, and one or two example requests. Writing this material in JSDoc comments does not work, since those comments are not extracted.

**Which annotations apply?** Ask one question for each:

- Does the tool leave everything unmodified? Set `readOnlyHint` to `true`.
- Might it delete or overwrite data? Set `destructiveHint` to `true`.
- Can it be repeated with the same arguments with no extra effect? Set `idempotentHint` to `true`.
- Does it talk to an external system, as most API tools do? Set `openWorldHint` to `true`.

**Will annotations enforce anything?** They will not alter execution. Annotations are hints addressed to clients, which may use them, for example, to auto-approve read-only tools or to ask for confirmation on destructive ones. The way the SDK runs the tool is the same whatever they say.